**`reach` when a file cannot be read**

`reach`, the Plugins API's classification of a Plugin version, is not reported as `contained` when a relevant file could not be examined. If the frontmatter or text of a skill, command or other Markdown file that could change the value was unreadable or past a size limit, the value is `null` or `privileged`. It is `remote` if something else the version declares makes it so. The Plugins API supports Claude Enterprise organizations only, not Claude Console organizations or those with HIPAA readiness enabled.